Oleksandra builds a Model Context Protocol (MCP) server that drafts product descriptions by asking the connected client to run an LLM. She named the model she wanted in the request, yet one client answered using a different model, and she suspects a bug.

It is not a bug. In an MCP `sampling/createMessage` request, the client has full discretion over which model to select. The optional `modelPreferences` parameter states only what the server would like, and the client MAY ignore it:

```json
"modelPreferences": {
  "hints": [{ "name": "claude-3-sonnet" }],
  "intelligencePriority": 0.8,
  "speedPriority": 0.5
}
```

Oleksandra can keep sending these preferences, but her server should not depend on a particular model being chosen. This applies to specification version 2026-07-28, in which sampling is deprecated (SEP-2577) while remaining specified for at least twelve months.